A property management office receives paper move-in forms and utility charts, and its part-time programmer, Ingrid, has been asked whether Claude could work with pictures of them. Her boss would also like illustrations for the tenant newsletter. The Multimodal Capabilities category of the Claude Cookbooks, Anthropic's repository of developer guides at anthropics/claude-cookbooks, is the place to look. Under Vision with Claude it lists four notebooks in the `multimodal` folder: getting started with images (`getting_started_with_vision.ipynb`), best practices for vision (`best_practices_for_vision.ipynb`), interpreting charts and graphs (`reading_charts_graphs_powerpoints.ipynb`), and extracting content from forms (`how_to_transcribe_text.ipynb`). For the newsletter there is a separate recipe, Generate images with Claude, at `misc/illustrated_responses.ipynb`. That one uses Claude with Stable Diffusion for image generation.